Account owners are the recommended contact for data privacy questions on Claude for Work, Anthropic's name for an organization's Team or Enterprise plan. Anthropic encourages any member with a question about data privacy in their Claude for Work plan account to reach out to the account owner or owners within their own organization.